# Scenario: missing features in an inherited Claude Code setup

A developer takes over a machine whose shell profile holds two lines:

```bash
export CLAUDE_CODE_DISABLE_NONESSENTIAL_TRAFFIC=1
export CLAUDE_CODE_DISABLE_OFFICIAL_MARKETPLACE_AUTOINSTALL=1
```

On the first day, Remote Control is unavailable. The first line explains it: any non-empty value for `CLAUDE_CODE_DISABLE_NONESSENTIAL_TRAFFIC` disables feature-flag fetching, and Remote Control is one of the features that need it. The same line accounts for the absence of auto-updates, release notes, the `/feedback` command, Claude-drafted feedback and the PR and MR status badge checks. Telemetry, error reporting and availability checks such as the fast mode check are off as well.

Next, the developer finds that plugin `command` sources aren't running in the background. Those runs are local commands, so a network switch seems an unlikely cause. Claude Code stops them under the same variable anyway, for the reason that they can trigger dependency installs.

The official plugin marketplace is also unregistered. The second line is responsible, since a value of `1` disables Claude Code's automatic registration of that marketplace.

The developer deletes both lines and relaunches `claude` from a shell where neither variable is set. Nonessential traffic is allowed again, but the marketplace remains missing. An earlier interactive session skipped the registration while the variable was set, and Claude Code doesn't retry that step once the variable is unset. A single command registers the marketplace, and it can be run at any time:

```bash
claude plugin marketplace add anthropics/claude-plugins-official
```